Streaming support in the Claude SDK tool runner covers six languages: Python, TypeScript, C#, Go, Java and Ruby. The tool runner is a beta helper that executes tools when Claude requests them and keeps the conversation state, and streaming lets you process each turn's response incrementally. Two SDKs fall outside that list for different reasons. PHP has a tool runner, but streaming is not currently available with it. Rust has no tool runner at all, so Rust programs use the manual tool-use loop.